**I'd like to see the raw HTTP request before I pick an SDK. Which URL and headers does a cURL call to Claude need?**

Send the request to the Messages API at `https://api.anthropic.com/v1/messages` with three headers and a JSON body:

```bash
curl https://api.anthropic.com/v1/messages \
  -H "Authorization: Bearer $(ant auth print-credentials --access-token)" \
  -H "anthropic-version: 2026-10-21" \
  -H "content-type: application/json" \
  -d '{
    "model": "claude-opus-5-6",
    "max_tokens": 1024,
    "messages": [{"role": "user", "content": "Hello, Claude"}]
  }'
```

The `Authorization` header carries a bearer token, which this example gets by running `ant auth print-credentials --access-token` with Anthropic's `ant` CLI. The `anthropic-version` header has the value `2026-10-21`, and `content-type` is `application/json`. In the body, `model` names Claude Opus 5.6 by its ID, `max_tokens` is 1024, and `messages` lists a single user turn.